**Planning a key rotation and a firewall change. What could break our Claude Workload Identity Federation issuers?**

It depends on each issuer's JSON Web Key Set (JWKS) mode. An issuer in `inline` mode has to be updated with the rotated keys, or tokens signed with a new key won't match anything in its JWKS. An issuer in `discovery` or `explicit_url` mode depends on its JWKS endpoint, so make sure the firewall change leaves that endpoint reachable on port 443. Three conditions make the exchange at `POST /v1/oauth/token` return `401 authentication_error`: a failed JWKS fetch, a stale JWKS, or a JWT signed with a key that isn't in the JWKS.